A legal secretary spends Friday tidying a matter kept in LawY. New papers have to go in, an old draft needs revising, and loose files should be sorted into a fresh folder. He asks which of these chores the connection to Claude supports.

LawY, a plugin in the Claude marketplace, runs through the LawY MCP server, which lets users read, write and move documents within their matters. Five of its 11 tools add, change or organize documents:

```
add_document
request_document_upload
update_existing_document
move_document
create_folder
```

The names line up with his list. Getting new papers in corresponds to add_document and request_document_upload, and revising the old draft corresponds to update_existing_document. The sorting job pairs create_folder, for the new folder, with move_document, for relocating the loose files within the matter.